**Default TTL of both `cache_control` forms**

`cache_control` on the Claude API defaults to a 5-minute TTL (cache lifetime) in both of its forms: the explicit marker on a content block and the top-level field for automatic caching. An agent loop that uses the two together and needs the 1-hour TTL has to write `ttl: "1h"` twice, once on the marker that ends the system prefix and once at the top level.

```json
{
  "cache_control": {"type": "ephemeral", "ttl": "1h"},
  "system": [
    {"type": "text", "text": "<agent prompt>", "cache_control": {"type": "ephemeral", "ttl": "1h"}}
  ]
}
```